**Q: I'm fairly new to Claude Code plugins. I'd love to have something look at what a person types and add a warning when they bring up security topics. Is there an event for that?**

Use the UserPromptSubmit hook event. It runs when the user submits a prompt, and Anthropic's hook-development skill (part of the plugin-dev toolkit) lists three uses for it: adding context, validating prompts, and blocking prompts. The skill's own example fits your case. It is a prompt-based hook, meaning an LLM evaluates it, and it returns relevant warnings when the prompt discusses auth, permissions, or API security:

```json
{
  "UserPromptSubmit": [
    {
      "matcher": "*",
      "hooks": [
        {
          "type": "prompt",
          "prompt": "Check if prompt requires security guidance. If discussing auth, permissions, or API security, return relevant warnings."
        }
      ]
    }
  ]
}
```

In a plugin's `hooks/hooks.json`, wrap this structure in `{"hooks": {...}}`.